Re-marking a customer is how a platform on Claude Platform shifts someone marked under only the zero data retention (ZDR) terms over to Enterprise Frontier Safeguards (EFS). It starts only after the account team confirms that the customer can be marked for EFS, and it ends the customer's ZDR. The order is:

1. Move the customer's ZDR requests to 30-day retention, or pause them.
2. Remove the mark.
3. Mark the customer again.
4. Check their status.

Their requests move to a workspace with EFS on only once Anthropic has approved the user profile.